**Q: Nobody on my team ever enabled the API key exception in Claude Console, so it has to be off. Why did an old script just change a member's role using an API key?**

The setting may be on without your team having touched it. In some organizations, Anthropic turned on **Allow API keys to perform sensitive actions** so that existing scripts would keep working. That setting permits API keys to make sensitive Admin API requests, those that can change access, weaken protections, or move data. Changing a member's role is among them.

Check the actual state on the Claude Console Security page, https://platform.claude.com/settings/security. If it's on and nothing in your organization still depends on it, turn it off.